Running `/security-review` in Claude Code performs a comprehensive security review of all pending changes. The command is entered directly in Claude Code:

```
/security-review
```

The README of anthropics/claude-code-security-review describes it as a slash command that ships with Claude Code by default and offers the same security analysis capabilities as the Claude Code Security Reviewer GitHub Action.